**Design review: an MCP server that asks the client for input**

*Proposal under review.* A server targets Model Context Protocol (MCP) specification revision 2026-07-28. Partway through handling a client request, it needs elicitation, one of the kinds of input a client can supply. The author plans this order of messages:

1. The client sends a request.
2. The server sends the client a JSON-RPC request of its own, asking for the input.
3. The client sends a JSON-RPC response containing the input.
4. The server answers the original request.

*Finding: steps 2 and 3 do not conform.* In this revision servers MUST NOT initiate JSON-RPC requests, which rules out step 2, and clients do not send JSON-RPC responses, which rules out step 3. Interactions begin with the client, which sends requests and notifications. The server's part is to answer each request with a result or an error, optionally preceded by notifications scoped to that request.

*Requested change.* Use the Multi Round-Trip Requests pattern, which serves a server that needs sampling, elicitation, or roots from the client to complete a request:

1. The client sends the request (id: 1).
2. The server answers with an `InputRequiredResult` containing `inputRequests`.
3. The client sends a new request (id: 2) carrying the original params plus the matching `inputResponses`.
4. The server returns the response.

*Notes for the client code.* The retry has a different id from the first request, and it repeats the original params instead of sending the `inputResponses` alone. In the corrected flow the client issues both requests and the server sends both responses.